Dynamic agent configuration in the Claude Agent SDK builds a subagent's `AgentDefinition` from runtime conditions. A factory function returns the definition, and the code calls that function inside the `agents` option of `query()`. Since the agent is created at query time, each request can use different settings. In Python:

```python
def create_security_agent(security_level: str) -> AgentDefinition:
    is_strict = security_level == "strict"
    return AgentDefinition(
        description="Security code reviewer",
        prompt=f"You are a {'strict' if is_strict else 'balanced'} security reviewer...",
        tools=["Read", "Grep", "Glob"],
        model="opus" if is_strict else "sonnet",
    )

options = ClaudeAgentOptions(
    allowed_tools=["Read", "Grep", "Glob", "Agent"],
    agents={"security-reviewer": create_security_agent("strict")},
)
```